**Three follow-ups for a mistaken setup credential**

A mistaken credential in Claude Enterprise MCP tunnel setup, such as an API key stored where the setup token belonged, stays valid. The follow-up depends on what it is:

- **A connect token that an install uses:** replace the connect token instead of revoking it.
- **Any other key or token:** look for its other uses, which revocation cuts off, and then have it revoked.
- **Another tunnel's setup token:** it appears on that tunnel's page.

For research preview tunnels, this guidance covers release 3.0.0 or later.